# Decision guide: where RBAC Group tasks happen in Claude Enterprise

An RBAC Group is a role-based access control group in a Claude Enterprise tenant. It can come from the Claude API, from the organization's admin settings, or from the identity provider, and these places do different jobs.

**To create a group from a script,** call `POST /v1/organizations/rbac_groups` on the Claude API. This choice is open only when the organization is on Claude Enterprise, because the RBAC Groups API serves no other kind of organization. A group made this way is given the source type `"direct"`.

**To give a group its roles,** use the admin settings. The API reports attached RBAC Role IDs in the group's `role_ids` field, but role attachment is read-only there. An automated setup that creates groups by API therefore still needs a step in the admin settings to attach roles.

**To find out where a group came from,** read its `source_type` field:

| Origin of the group | `source_type` |
|---|---|
| Created via the RBAC Groups API | `"direct"` |
| Created in the organization's admin settings | `"direct"` |
| Provisioned by the identity provider | `"scim"` |

The field separates identity-provider groups from directly created ones. It does not separate the two direct routes, since a group built in the admin settings and a group built by an API call both report `"direct"`. A team that needs to know which groups its script made can keep the `id` values that the create calls return.